**Q: How many font sizes and weights for an MCP App in Claude?**

Three sizes and two weights. For an MCP App, meaning an interactive interface shown inside a Claude conversation, the design guidelines set a size scale with three levels: heading, body, and caption. They pair that scale with two weights, regular and emphasized. If your mockup has five text sizes plus light, medium, and black weights, map each piece of text onto one of those three levels and one of those two weights. The reason for the limit is that it produces a clear hierarchy without adding visual noise.